`Buffer.from(await response.arrayBuffer())` converts the body of a Files API download into a Node.js `Buffer` when using the Claude API TypeScript SDK. Here `response` is what `client.files.download` resolves to. The buffer then goes to `fs.promises.writeFile` along with a destination path, which the caller picks. The `fs` module comes from a default import, and the SDK must be 0.119.0 or later.

```typescript
import fs from "fs";

const response = await client.files.download("file_011CNha8iCJcU1wXNR6q4V8w");
const content = Buffer.from(await response.arrayBuffer());
await fs.promises.writeFile("output.txt", content);
```